Before handing her marina berth-booking system to a colleague, a developer wants a short checklist for the part where Claude changes the app's source files. That part uses the text editor tool, named `str_replace_based_edit_tool`, with type `text_editor_20250728` for Claude 4 and later models. It is a client-side tool, so her own code carries out each file operation that Claude requests through the Messages API.

Five implementation practices belong on the checklist:

1. Give Claude clear context: say which files to examine or which issue to address.
2. State file paths explicitly, above all when several files or directories are involved.
3. Create a backup before any edit.
4. Treat unique text replacement carefully, so that each `str_replace` command matches exactly one location or gets an error message back.
5. Verify the changes afterward, with tests or another check that the code still works.